**Q: Bare minimum for a hillclimb `state.json`?**

Three top-level arrays are required in the v2 schema:

```ts
{
  metrics:  Metric[],
  variants: Variant[],
  examples: Example[],
}
```

`metrics` describes what each example is graded on. `variants` lists the versions being compared, and the baseline has to be the first element; the later ones have ids such as `"v1"`. `examples` holds every row in the eval set, so it is the complete set and not a sample of interesting cases.

With these three present, the renderer can produce `report.html`. Fields such as `source`, `perf_fields`, `metrics_md` and `summary` are optional additions.